**How does Claude log in to my VM for computer use?**

*I assumed I'd give the API an address so Claude can connect to the machine. Where does that go?*

Claude never connects to the computing environment directly. The computer use tool (`computer_toolset_20260801`) is a client toolset, meaning your application runs each call in an environment under your control. Your application sits in the middle and does four things:

1. It receives Claude's tool use requests from the API response.
2. It converts each request into an action in your environment.
3. It captures the outcome, such as a screenshot or command output.
4. It sends those results back to Claude.

A `left_click` request therefore takes effect on the VM only when your code performs the click.